**Q: How do I kick off a new task from the `claude agents` screen? I have a screenshot of the bug. Do I need to give the session a name first?**

No name is needed up front. In Claude Code's agent view, type your prompt in the input at the bottom and press `Enter`. That starts a new background session, a full Claude Code conversation that keeps running without a terminal attached. Paste your screenshot into the prompt before dispatching to include it with the task; diagrams work the same way.

The session is named automatically from your prompt, with a short label written by a Haiku-class model. If you don't like the label, select the row and press `Ctrl+R` to rename it. Agent view is in research preview.